# Worked example: reading three activities from the Claude Compliance API

These items illustrate the `data` array returned by `GET /v1/compliance/activities`. The values are placeholders, and the required `actor` field is omitted for brevity.

```json
[
  {
    "type": "gitlab_configuration_updated",
    "gitlab_configuration_id": "<configuration id>",
    "hostname": "gitlab.example.com",
    "previous_is_active": true,
    "is_active": false,
    "access_token_updated": true
  },
  {
    "type": "gitlab_configuration_deleted",
    "gitlab_configuration_id": "<configuration id>",
    "display_name": "Plugins",
    "hostname": "gitlab.example.com",
    "port": 8443
  },
  {
    "type": "claude_gdrive_integration_created",
    "integration_id": "claude_sync_source_01HX..."
  }
]
```

**First item.** An organization admin updated a self-managed GitLab configuration. The pair `previous_is_active` and `is_active` shows the active state going from `true` to `false`. No `previous_display_name`/`display_name` or `previous_port`/`port` pair appears, which fits the rule that pairs are recorded only for settings changed in the update. The `hostname` did not change, since it is immutable and is there for context. `access_token_updated: true` says that the access token was replaced, while the token itself is absent because secret credentials are never recorded. The other flag of this kind on the activity is the optional boolean `custom_ca_certificate_updated`.

**Second item.** An admin deleted a self-managed GitLab configuration (`GitlabConfigurationDeleted`). Of its configuration fields, only `gitlab_configuration_id` is required. The `display_name`, `hostname` and `port` shown here are optional and may be null.

**Third item.** This is a `ClaudeGdriveIntegrationCreated` activity: a Google Drive integration was enabled for the organization. The required `integration_id` is the integration's tagged ID, in the style of "claude_sync_source_01HX...".